**Handoff note for the next owner of the data-analysis agent**

You are inheriting an agent on Claude Fable 5.2 that is midway through a preserved-thinking cleanup on the Claude API. Here is what you need to continue.

*Why breaks happen.* On this model the `signature` of every `thinking` block records the producing model and the producing conversation. The conversation part covers three things: the top-level `system` prompt, the set of `tools`, and each message that came before the block. When our harness rewrites any of those between requests, earlier reasoning stops being valid.

*How we have been working.* We follow the `preserved-thinking-migration` subcommand of `/claude-api`. It identifies the edits that this specific harness makes and treats the API's own response as the evidence, both that an edit exists and that a fix removed it. Fixes go in one at a time.

*The loop.* We have an eval, so the fixing runs under the `hillclimb` subcommand with the drop count as the metric. Please hold to a single change per round. Measure it, then keep it or revert it before starting another.

*What you need not wait for.* The `cost-optimize` subcommand is a sibling workflow and not a prerequisite, so our cleanup can proceed without it. It is still useful to look at. A prefix edit (a change to content already sent) that turns up in its audit for mid-task cache-breakers is the same finding as one of our breaks, and a fix we make will usually be visible in its cache-hit numbers.